**The final prompt in a RAG pipeline**

The final prompt in a RAG (retrieval-augmented generation) pipeline combines two things: the user's question and the most relevant text chunk found by the vector database search. Building it is the sixth step, and sending it to Claude is the seventh. Because the prompt carries relevant context from the document, Claude can give an informed answer based on the specific information in the knowledge base.